The `/chronology` skill in Anthropic's claude-for-legal repository (litigation-legal plugin) explains why it handles privilege with a gate, a required choice of screening posture before extraction, and not just a warning. In its words, "a warning gets read once and forgotten." A gate, by contrast, forces the posture decision into the record. As a result every chronology file carries its own provenance, and anyone reading it later knows whether the entries were derived from privilege-screened material.